Motion is a Claude artifact template, in beta and available only on Team and Enterprise plans, that builds animated explainers, charts, and walkthroughs from your content. You can ask Claude to change any detail, like a word, a number, or the timing, and the rest of the animation stays as it was. The result exports as an MP4 video. Motion is on by default on Team plans and off on Enterprise plans until an owner turns it on.